**Which part of a budgeted prompt never lines up between calls?**

Prompt caching cuts cost and latency by reusing prompt prefixes across calls. In a Claude agent loop that has an advisory token allowance, one element fails to match from one call to the next: the running indicator of how many tokens are left. The reason is that the platform adds it server-side every time a request arrives. This element is the budget-countdown marker, produced when `task_budget` is set through the Messages API with a supported model and the beta header `task-budgets-2026-03-13`.